`handle_item`, the Python SDK method that services one claimed work item in a Claude Managed Agents self-hosted sandbox, skips non-session work items by itself. A drain loop, which claims items from the work poller until the queue is empty, can therefore pass along everything it receives. No test of `work.data.type` is needed before the call. TypeScript names the method `handleItem` and Go names it `HandleItem`.